**No batches, no Managed Agents, no `application` profiles**

Message Batches, Claude Managed Agents, and billable code execution share a trait: none can be charged to a customer. An organization that must charge every Claude API model request to a customer therefore can't use them. It faces a second restriction on user profiles, the records that represent customers: the `access_type` has to be `passthrough`, and billing an `application` profile returns `linked_billing_required`. Anthropic calls such an organization *limited to billing customers*, a special case of Linked billing, the beta Claude Platform OAuth feature.